The Usage and Cost Analytics API (beta) works the same way for Claude Console organizations and Claude Enterprise organizations. Its endpoints, parameters, and response fields are shared, so a single integration serves both organization types. In a Claude Enterprise organization, the API can also break down cost and token usage by claude.ai project and project tag, which supports chargeback, meaning assigning costs back to the projects that incurred them.